While watching Claude edit a file on a test desktop, a support engineer sees a lowercase letter appear where a shifted keypress was sent, and wants to know how keyboard and mouse input are handled. The example driver in the Computer Toolset Quickstart, part of Anthropic's anthropics/claude-quickstarts repository, follows a few rules.

The `key` tool accepts a name such as `Return` or `Page_Up`, a single character, or a chord, meaning keys pressed together, such as `ctrl+s`. A letter under a held shift is one of the things the driver leaves out, so `shift+a` types `a`. That explains what he saw.

For clicks, a call without a coordinate acts where the pointer last was. If the click's `text` holds a modifier chord, the driver holds that chord down during the click.